A product lead at a travel startup has watched her team's assistant grow slow and expensive. Each new model release also leaves her wondering which parts of their code still earn their place, and she wants a short set of principles for the next planning meeting.

Anthropic published one on April 2, 2026, in the Claude Platform article "Agent Harness Design: 3 Patterns for Harnessing Claude's Intelligence". An agent harness is the software scaffolding around a model, including its loop, tools, context management and guardrails. The article recommended three patterns for building applications that keep pace with Claude's evolving intelligence while balancing latency and cost:

1. Use what Claude already knows, by building on tools it understands well.
2. Ask what you can stop doing, by testing assumptions about what Claude can't do on its own.
3. Carefully set boundaries with the agent harness.